A backend developer has built a proxy that validates incoming tokens as an OAuth resource server, expecting its own identity in the audience claim (`aud`). Tokens from Claude Desktop arrive with the desktop app's client ID there instead.

The setting behind this in Claude Desktop on 3P is `bearerTokenType`, an attribute of the `inferenceIdpOidc` identity-provider object (since version 2.7032.0). Its default, `id_token`, sends an ID token, whose audience is `clientId`. The other value, `access_token`, suits a gateway, proxy, or server that validates as an OAuth resource server, and that token's audience must be the gateway, proxy, or server.

His company uses Entra ID, where the scopes decide the audience, so he switches the type and adds the proxy's API scope to `scopes`:

```json
{
  "bearerTokenType": "access_token",
  "scopes": "api://<server-app-id>/.default"
}
```